**`bearerTokenType` in `inferenceGatewayOidc`**

`bearerTokenType` is an enum in the Claude Desktop on 3P `inferenceGatewayOidc` object that selects which token is sent as the bearer credential. Its values are `id_token`, the default, and `access_token`. Choose `access_token` for a gateway, proxy or server that validates as an OAuth resource server. The audience (`aud`) differs between them: an ID token's audience is `clientId`, while an access token's audience must be your gateway, proxy or server. `inferenceGatewayOidc` is deprecated but keeps working.

```json
"bearerTokenType": "access_token"
```